`starting_at` and `ending_at`, the two ends of a range in Claude Platform's Usage and Cost Analytics API (beta), are both rounded down. When `time_bucket_width` is set, they round to a UTC bucket boundary. When no bucket width is given, they round to the hour. Comparing two reads therefore calls for ends that neither read shifts. If one read uses `1d` buckets, UTC midnight is such a boundary for both the start and the end.